**Rules that work on laptops but not in the pipeline**

Grace, a release manager at a retailer, configured Claude Code policy in claude.ai Admin Settings. Her developers' laptops follow it, yet the nightly CI job ignores it, even though the job uses the company's own API key.

The cause is how server-managed settings are matched to sessions. A Claude Code session gets the managed settings of whichever organization owns the credential it authenticates with. The job's key came from the Claude Console at platform.claude.com, so it belongs to the Console organization where it was created. That organization is separate from the company's claude.ai Team or Enterprise organization, and settings from claude.ai Admin Settings don't reach sessions using that key.

Grace can switch the job to an OAuth token authorized for the claude.ai organization (not for `--bare` jobs), or deploy a managed settings file to the CI machine.